**Availability matrix: interleaved thinking in the Claude Messages API on five platforms**

Interleaved thinking, Claude's reasoning between tool calls, is offered on select models, with a status of either available or beta. The table covers available status in the Messages API on five of the platforms that carry the feature. Amazon Bedrock and Amazon Bedrock (bedrock-runtime) are separate listings with different models.

| Models | Claude API | Amazon Bedrock | Amazon Bedrock (bedrock-runtime) | Claude Platform on AWS | Claude Models on Google Cloud (Anthropic managed) |
| --- | --- | --- | --- | --- | --- |
| Claude Fable 5.1, Fable 5, Opus 5.5, Opus 5, Opus 4.8, Opus 4.7, Sonnet 5.5, Sonnet 5, Haiku 5.5 | Yes | Yes | Yes | Yes | Yes |
| Claude Fable 5.2, Opus 5.6, Opus 4.6, Sonnet 5.6, Sonnet 4.6 | Yes | No | Yes | Yes | Yes |
| Claude Mythos 5.2 | Yes | No | Yes | No | Yes |
| Claude Mythos 5.1 | Yes | Yes | Yes | No | Yes |
| Claude Mythos 5 | Yes | Yes | No | No | Yes |
| Claude Mythos Preview | Yes | No | No | No | No |

"No" means that the model isn't listed there for this feature.

Three patterns make the table easier to remember. The nine models in the first row appear in every column. The five in the second row are missing from Amazon Bedrock only. Mythos models differ platform by platform: Claude Platform on AWS lists none, and Mythos 5 is the one model here that Amazon Bedrock lists and bedrock-runtime omits.

**Data handling.** The feature is eligible for zero data retention, with restrictions that apply to Covered Models, and it is eligible for HIPAA readiness. The applicable endpoint is `/v1/messages`.